An engineering manager named Tomás is writing down the testing questions that eat his team's week: what is untested, why last night's run failed, whether Friday's release is safe. His team works in Qase, and he wonders whether a single add-on for Claude handles most of the list.

The Claude marketplace listing for the Quality Supervisor plugin names seven areas that it covers for Qase. They are coverage gaps, failure triage and root-cause, flakiness vs. regression, release-readiness gating, a visual quality pulse for any period, branch impact analysis with a regression checklist, and linking autotests to Qase cases by meaning. Tomás can set his questions beside those areas: untested features fall under coverage gaps, last night's failures under triage and root-cause, and Friday's decision under release-readiness gating. The listing says this work is driven through the Qase MCP server.